A Mac administrator at a design agency is puzzled. His management console says the profile reached every MacBook, the Claude app displays no error, and yet the provider settings in the app can still be changed by the user.

He should look for a typo in the key names. On macOS, Claude Desktop on third-party (3P) looks up managed keys in the MDM profile by name, and a misspelled key is ignored silently, with no error reported. If the window at **Developer → Configure Third-Party Inference…** is still editable, no recognized key reached the app, whatever the MDM says about delivery. The known exception is a profile that deliberately sets only app-behavior keys, where an editable window is expected.

He checks the spelling of each key in the profile, then exports and pushes the corrected profile.